# Scoring rubric: runtime readiness of an Agent Skill

Use this rubric to grade an Agent Skill, a directory containing a `SKILL.md` instruction file with optional scripts and reference files. Award one point per criterion.

**Criterion 1: The metadata stands on its own.** At startup, the `name` and `description` from each Skill's YAML frontmatter are loaded into Claude's system prompt. `SKILL.md` and the remaining files are read later, on demand, through bash Read tools.
- Pass: the two fields say what the Skill does and when to use it.
- Fail: that information appears only in the body of `SKILL.md`.

**Criterion 2: Paths and names suit a filesystem.** Claude navigates the Skill directory as it would a filesystem.
- Pass: `reference/guide.md` with a forward slash, and `form_validation_rules.md` as a name that signals content.
- Fail: a backslash in any path, or a name such as `doc2.md`.

**Criterion 3: Each mention of a script shows its intent.**
- Pass: "Run `analyze_form.py` to extract fields" where execution is wanted, and "See `analyze_form.py` for the extraction algorithm" where Claude should read the file as reference.
- Fail: a script is named with no indication of whether to execute it or read it.

**Criterion 4: Dependencies match the target platform.**

| Platform | Package situation |
|---|---|
| claude.ai | Installs from npm and PyPI; pulls from GitHub repositories |
| Claude API | No network access; no package installation at runtime |

- Pass: `SKILL.md` lists the required packages, and the author has verified them in the code execution tool documentation.
- Fail: a Skill intended for the Claude API relies on downloading or installing something while it runs.